**I restricted the credential's `allowed_hosts` to one domain. Do the key's own permissions still matter after that?**

They do, because the two controls limit different things. On a Claude Managed Agents (beta) environment-variable credential, this setting decides which hosts the secret can be substituted for:

```json
"networking": {
  "type": "limited",
  "allowed_hosts": ["api.notion.com"]
}
```

It keeps the key from being sent to other hosts, but it says nothing about what happens at the permitted one. There, the agent can do anything the key allows. If the key carries broader permissions than the task needs, unexpected agent behavior can do more damage, which is called a larger blast radius. Issue a key with only the permissions the job requires and store that one in the vault, in addition to limiting hosts.